A deployment on Anthropic's side can briefly break the connection test that an MCP tunnel client in Claude Enterprise runs with `doctor`. One bad result is therefore a reason to retry before changing any configuration. Only if the retry gives the same outcome do you review the address and settings of the network's forward proxy and look up the error message. This guidance applies when an `auth` line starts with `FAIL`.